"Totals only, never people" is the payroll rule of month-end-prep, a skill in Anthropic's Small Business plugin. Under it, the close packet (the files exported at the end of the monthly close) carries the month's payroll totals and the number of runs. No employee name, rate or per-person amount leaves the payroll connector. The skill's reason is that such details are payroll data, and `payroll-prep` is where they belong.